A developer who reaches Claude through Microsoft Foundry builds the Messages API address from two parts. The host starts with their own Foundry resource and ends in `services.ai.azure.com`. The path is `/anthropic/v1/messages`, with an `anthropic` segment before the version. With the resource stored in the environment variable `ANTHROPIC_FOUNDRY_RESOURCE`, messages are created by sending a POST to this URL:

```
https://$ANTHROPIC_FOUNDRY_RESOURCE.services.ai.azure.com/anthropic/v1/messages
```